**Empty thinking text from Claude Sonnet 5.5**

You enable adaptive thinking on Claude Sonnet 5.5, find blocks of type `thinking` in the response, print them, and see nothing. The blocks are present but blank because this model leaves the text out unless asked otherwise. Compare the two Anthropic Python SDK arguments:

```python
thinking={"type": "adaptive"}                           # blocks have empty text
thinking={"type": "adaptive", "display": "summarized"}  # blocks hold a summary
```

What the second form gives back is a summary of the reasoning. The field responsible is `display`, which falls back to `"omitted"` on Claude Sonnet 5.5.